PDF support is the Claude Platform feature that lets a developer hand Claude a PDF and ask questions about what it contains. The questions can cover written text as well as pictures, charts, and tables on the pages. Common applications include analyzing financial reports along with their charts and tables, pulling key information out of legal documents, assisting with the translation of documents, and turning the information in a document into a structured format.